Scheduling observation windows for a fleet of imaging satellites is the hardest problem one aerospace software team gives Claude Opus 4.8. A new hire hard-coded the top setting on the theory that more thinking always wins.

The setting in question is `max`, the highest level of the effort parameter, which trades tokens for intelligence. On Claude Opus 4.8, `max` delivers performance gains in some use cases, and an intelligence-demanding task like this one is where it deserves a trial. It is not automatically the best choice, though. The extra token usage might bring diminishing returns, and the setting is sometimes prone to overthinking.

The team therefore tests it: the same scheduling problems run at `max`, `xhigh` and `high`, with quality and tokens recorded. Runs at `max` or `xhigh` get a large max output token budget, starting at 64k tokens.